# Decision guide: which cleanup does a heavy file need before Claude for M365 edits it?

Claude for M365 works inside Excel and PowerPoint, and files with very large ranges, many shapes, or heavy formulas can slow the app down. Match your situation to an action.

| Situation | App | Action | Save a copy first? |
| - | - | - | - |
| You do not know why the workbook is heavy | Excel | Review, Workbook Statistics, for counts of cells, formulas, and objects | Not called for |
| You suspect hidden shapes or pictures | Excel | Home, Find & Select, Selection Pane | Not called for |
| Empty cells carry formatting | Excel | Review, Check Performance | Yes |
| The deck has large pictures | PowerPoint | Picture Format, Compress Pictures, with "Apply only to this picture" cleared | Yes |
| The deck has audio or video | PowerPoint on Windows | File, Info, Compress Media | Yes |

The copies matter for different reasons. Check Performance removes formatting from every cell that looks empty, and cells used for pixel art are among them. In PowerPoint, there is no undo for deleting cropped picture areas or for discarding editing data.

Each app also has a way to narrow the work itself. When a workbook remains too large after Excel's tools have done what they can, copy only the sheets you need into a new workbook. With a large presentation, compress before requesting large changes, and have Claude change a few slides per request.